**Can I make a leaked key less useful to whoever finds it?**

*All our calls to Claude Managed Agents come from a few static office and server IPs. Can we reject traffic from everywhere else?*

Yes, consider IP allowlisting, which is in beta. It fits organizations whose requests come from fixed public IP addresses under their control. Once it is on, covered endpoints, including those for agents, sessions and vaults, reject requests from addresses that are not listed.

On the covered Managed Agents endpoints, the check applies both to requests made with an API key and to those made with an access token from Workload Identity Federation. A leaked key or token becomes much harder to use on those endpoints. One platform condition matters: for Managed Agents (also beta), IP allowlisting works only on the first-party Claude API.